**Sizing `max_buffer_size` (Claude Agent SDK, Python)**

`max_buffer_size`, the message buffer limit in `ClaudeAgentOptions`, should be set according to the use case. The Claude Cookbook recommends 10MB for typical multimodal work and a higher value for large document processing.

```python
from claude_agent_sdk import ClaudeAgentOptions

options = ClaudeAgentOptions(max_buffer_size=10 * 1024 * 1024)  # typical multimodal work
```

After choosing a value, monitor for buffer errors and adjust it accordingly. The cookbook also suggests considering whether full images need to be passed at all, because descriptions or smaller thumbnails are sometimes enough.